A sustainability manager has been asked to offset part of her company's emissions. A colleague mentions a supplier that buries plant-derived oil, and she wants to know what she would actually be buying and who else buys it.

The supplier is Charm Industrial, and what it sells is carbon removal credits. Each credit is a verified certificate standing for one ton of CO₂ permanently removed from the atmosphere. Charm sells them to companies seeking to offset their emissions. Anthropic's case study on Charm Industrial names Stripe, JP Morgan and Google among the customers that rely on these credits. So a purchase of one credit corresponds to one ton removed, and the removal comes from biomass converted into bio-oil and stored in underground wells.